Claude Tag, which puts Claude in a team's workspace channels, replies in whichever form fits the task. The five forms are:

- A reply: a message in the thread, like any teammate's.
- A file or chart: attached to the thread with a note on its sources.
- An interactive page: one that anyone with access to the channel can open.
- Something Claude keeps current: any of these, updated in place over time.
- Work done in a connected tool: a pull request opened, a ticket filed or a record updated, with the result posted back in the thread.